Not every setup should use async tools, the Claude Managed Agents feature that allows an agent to work and reply while tool calls are running. Leave `async_tools` off on Amazon Bedrock. Leave it off on a self-hosted Claude Managed Agents server as well, and on any model that does not support the feature. The second case is easy to misread: it concerns a self-hosted server, and a self-hosted sandbox is a different thing.